Who pays when agent sessions on a self-hosted Claude Managed Agents server are reviewed for risky behavior? Your organization does. The review work consists of model calls routed through your inference provider, and the model called is Claude Haiku 5.5. These are the charges associated with risk detection checks.